Retention and access for delivered Claude Platform trace data depend on the observability service you picked, which holds the OpenTelemetry spans outside Anthropic under its own controls. The route also matters when you map where data flows. Spans that travel straight from your own environment to your exporter are the ones from the Claude SDK, called SDK spans.